# Worked example: planning around MCP Apps support

Priya is building an interactive chart that should appear inside a chat. The fitting Model Context Protocol (MCP) extension is MCP Apps, identifier `io.modelcontextprotocol/ui`, which renders interactive HTML interfaces inline in the conversation. She consults the community-maintained MCP Extension Support Matrix one category at a time.

**Where will people see the chart?** That question belongs to the host applications category: apps such as chat assistants, IDEs and coding agents, where people use MCP servers directly. Some of her users work in Kiro and others in Cherry Studio. Both are marked as having partial support for MCP Apps. Cherry Studio also carries a partial mark for Skills over MCP, the extension for discovering skills and reading their files. Priya plans to try her chart in each host before promising that it works there.

**What will she debug with?** The developer tools category holds tools for building, testing and debugging MCP servers: Postman, MCPJam, MCP Inspector and the mcpc MCP CLI.

**What if her team writes its own client?** The frameworks and SDKs category lists libraries for building an MCP client or agent. The MCP TypeScript SDK supports MCP Apps via the `ext-apps` repository (`modelcontextprotocol/ext-apps`). The MCP Swift SDK has partial MCP Apps support. The partial mark on the MCP Go SDK concerns a different extension, OAuth Client Credentials, and says nothing about her chart.

Priya settles on the TypeScript SDK with `ext-apps` for an in-house client.